Copying figures from terminal output into an HTML summary, a developer tuning a board-game rules explainer transposes two digits and marks the wrong variant as the winner. Nobody notices until a colleague compares it with the main report.

A custom results page in the Claude API hillclimb workflow, which compares variants across rounds, contains no typed-in numbers. The developer runs the report builder first, the tool that produces `report.html`. His page script then computes every number from the run's files: `results.jsonl` for results, `_state.json` for the split and the best variant, `errors.jsonl` for errors, and `vN/change.*` for each variant's change. Per-case scores come from `trajectory/scores.tsv`, which the builder writes. The "best" marker is read from `_state.json`, and a cost that cannot be computed appears as "not measured", never `$0`.